**Giving one group an artifacts feature in Claude**

Suppose an admin wants only the marketing team to start artifacts from the Slides template. On a Claude Enterprise plan, the tool for limiting an artifacts feature to certain groups is a custom role. The feature must be on in organization settings first, because that setting sits above the roles as the main switch: a role can't unlock something the organization has turned off.